**Q: One of our tenant admins shows up as "No organization" in Claude for Government, and he says he can't use Claude at all. Is his account broken?**

That label is expected for an administrator who hasn't joined an organization. A Claude for Government tenant administrator doesn't have to belong to any organization or hold a seat, since the tenant administrator list is separate from organization roles. Someone in that position appears as **No organization** on the Admins page of the tenant admin portal.

The limit he has run into is also expected: a tenant administrator who belongs to no organization can't use Claude until they join one. If he needs Claude for his own work and not only for administration, he has to join an organization first.